**Too many subscriptions, and abandoned ones**

Site reliability engineer Aiko sees two problems on a Model Context Protocol (MCP) server: one script registers callbacks by the thousand, and registrations from vanished clients pile up. She has been deleting them by hand.

The MCP Events Extension (SEP-3415, created 2026-10-05, status Final) addresses this server-side resource exhaustion in two ways. `ResourceExhausted` limits cap subscription flooding. In addition, webhook subscriptions live under a TTL (time to live) that the client refreshes, and they expire at the TTL the server granted if no refresh arrives.

The client suggests a TTL, but the server's grant is authoritative, so Aiko can grant short TTLs and let abandoned subscriptions lapse. A server that grants long or no-expiry TTLs explicitly accepts the retention burden and opts into persisting those subscriptions for the granted lifetime.